`create_pull_request` is the GitHub MCP tool that finishes the pull request workflow in Claude Managed Agents (beta). Two steps come before it. First, the agent edits files in the repo mounted as a `github_repository` resource. Second, it pushes the branch via `bash`, authenticated through Anthropic's git proxy using the resource's `authorization_token`. The tool call then creates the PR, and it is authenticated via the vault, which holds the GitHub MCP OAuth credential.